**How to get access to Claude Mythos 5.2 and pick the right model ID**

1. **Apply for verification.** Only organizations verified through Anthropic's verification programs can use Claude Mythos 5.2. Find the program that covers your use case, for example the Cyber Verification Program, and submit an application to it.

2. **Choose a platform and copy its ID.** The model is offered on five platforms. Four of them share one ID, and Amazon Bedrock uses a longer form.

| Platform | Model ID |
| :-- | :-- |
| Claude API | `claude-mythos-5-2` |
| Amazon Bedrock (bedrock-runtime) | `global.anthropic.claude-mythos-5-2` |
| Claude Models on Google Cloud (Google managed) | `claude-mythos-5-2` |
| Claude Models on Google Cloud (Anthropic managed) | `claude-mythos-5-2` |
| Microsoft Foundry | `claude-mythos-5-2` |

3. **Record the lifecycle dates.** Claude Mythos 5.2 came out on November 9, 2026 and is listed as Active (verification required). Retirement will not happen before November 9, 2027, which is the earliest date to put in a migration calendar.

4. **Decide how requests should run.** The base price is $8 per million input tokens and $40 per million output tokens. Work sent through the Batch API costs 50% less on input and on output. When output speed matters more than cost, fast mode gives faster output from Claude Mythos 5.2 in Messages API requests, and it carries premium pricing.